**Q: Passwordless registration for people who use Claude already. Does Anthropic offer anything for that, and what's it called?**

The feature is called Signing in with Claude. It covers both moments: a new user can create an account in your product with their Claude account, and a returning user can log in with that same account, so nobody has to choose a new password. It's one of the features powered by Claude Platform OAuth, where people use their Claude account to approve what your product asks for. Factor in its status before you depend on it. Claude Platform OAuth is in beta, its endpoints, parameters, and behavior can change, and it might not be suitable for production use.